Eight times as much code per quarter: that was the average output of Anthropic's software engineers compared with the 2021 to 2025 period. Quality controls stayed in place alongside the increase, with a named human owner on each pull request, approval needed before any change merges, and one common set of CI gates for all changes. The 8x figure and the claim about quality come from CI engineer Sachin Malhotra, in his August 18, 2026 article on Claude Tag as Anthropic's first responder for CI/CD failures.